**Q: curl example for triggering a Claude Code routine?**

Set `ROUTINE_ID` to the routine's `trig_`-prefixed identifier and `ROUTINE_TOKEN` to its per-routine bearer token, both from the Claude Code web UI, then run:

```bash
curl -X POST https://api.anthropic.com/v1/claude_code/routines/$ROUTINE_ID/fire \
  -H "Authorization: Bearer $ROUTINE_TOKEN" \
  -H "anthropic-version: 2026-10-21" \
  -H "Content-Type: application/json" \
  -d '{"text": "Sentry alert SEN-4521 fired in prod. Stack trace attached."}'
```

This starts a new run of the routine, a saved configuration in Claude Code on the web, and passes the `text` value alongside its saved prompt. The endpoint is experimental and requires a claude.ai Pro, Max, Ultra, Team or Enterprise plan with Claude Code on the web enabled.